**Q: I just set up the Zoom plugin for Claude, and I assumed I could call the Contact Center iOS skill myself, like I do with `/start` or `/debug-zoom`. Is that how it works?**

No. The Zoom plugin's `contact-center/ios` skill, in Anthropic's `anthropics/knowledge-work-plugins` repository, is marked `user-invocable: false` in its front matter. It lists six trigger phrases instead:

```yaml
user-invocable: false
triggers:
  - "contact center ios"
  - "zcc ios"
  - "zoomccinterface ios"
  - "handleRejoinVideoOpenURL"
  - "zoomccservicedelegate"
  - "scheduled callback ios"
```

Some of these are plain phrases about the product, such as "contact center ios" and "scheduled callback ios", while "handleRejoinVideoOpenURL" and "zoomccservicedelegate" take the form of code identifiers. The skill itself covers the Zoom Contact Center SDK for iOS.